Sending back the results of its own client tools is all an application must do to release a pending URL retrieval on the Claude API. The retrieval is pending when Claude requested it in the same group of parallel tool calls as a client tool, in which case the response ended with `stop_reason: "tool_use"` ahead of the fetch. Only the client calls get `tool_result` blocks. The retrieval itself never needs one, since web fetch is a server tool: the API executes it and places the content in the conversation.